When Claude scripts your tool calls, the script runs in the same sandbox containers that the code execution tool uses, and what those containers hold can be kept for as long as 30 days. The affected traffic is any `/v1/messages` request that includes the `code_execution` tool. This retention is tied to the data handling status of programmatic tool calling on Claude Platform, which is listed as not eligible for zero data retention (ZDR).